`mcp__claude-platform-docs__search_docs` is an example of the full name that Claude Code gives to a tool of the Claude Platform docs MCP server, the server that provides current Claude Platform documentation. The name opens with the prefix `mcp__`, continues with the server name (here `claude-platform-docs`), and in this example ends with the tool name `search_docs`:

```
mcp__claude-platform-docs__search_docs
```